Three research stages and one adjacent category make up the map of function and workflow use cases that Anthropic gives for Claude Science. The lifecycle opens with "Discover and plan," continues with "Analyze" and ends with "Polish and publish." Document and regulatory work sits beside those stages and is handled by the neighboring Claude surfaces Cowork and Microsoft 365. This arrangement comes from the Claude Science product guide.